**Q: I'm building a traffic inventory for self-hosted Claude Managed Agents and copied the server's destination list. We also run the egress gateway. Is it already accounted for?**

It isn't. The server's list of destinations covers the server alone, so the egress gateway needs its own line in your inventory.

The egress gateway is an optional component. When you run it, it connects to the hosts that you list for it, and it sends those hosts the credential values that you store for them. Record both the host list and the fact that stored credential values travel to those hosts. Workers need a separate entry too, because their network access comes from the container, VM, or other sandbox that they run in.